**My AWS credentials came with a session token as well as the two keys. Where do I put it when I curl Bedrock for memory versions?**

It goes in a header named `x-amz-security-token`. In the example request for the beta List Memory Versions endpoint of the Claude API on Amazon Bedrock, the token travels alongside AWS Signature Version 4 (SigV4) signing, which uses the access key ID and the secret access key:

```bash
--aws-sigv4 "aws:amz:$AWS_REGION:bedrock" \
--user "$AWS_ACCESS_KEY_ID:$AWS_SECRET_ACCESS_KEY" \
-H "x-amz-security-token: $AWS_SESSION_TOKEN"
```

The `--user` option holds only the two keys, separated by a colon, and the token stays in its own header. Double quotes around that header let the shell expand `$AWS_SESSION_TOKEN` to its value.